When a domain list moves from Claude's Messages API to Managed Agents (beta), entries that carry a path after the host, like `example.com/blog`, need attention. Managed Agents does not permit paths in the domains listed for its fetch tool, a point on which it departs from the Messages API. The affected settings are `allowed_domains` and `blocked_domains` on the `web_fetch` entry of the agent toolset.